**We add workspaces all the time and I keep forgetting to enable our federation rule on each new one. Is there a way to cover them all automatically?**

Yes. Send `applies_to_all_workspaces` as true to the Claude API's Update Federation Rule endpoint (`POST /v1/organizations/federation_rules/{federation_rule_id}`):

```json
{"applies_to_all_workspaces": true}
```

The rule is then enabled for every workspace in the organization, and workspaces created later are included. The target service account must still be a member of the workspace a token is scoped to; membership in the default workspace is implicit.

Turning the setting off has a guard. Sending `false` is rejected with a 400 if that would leave no workspace enabled. A rule that has only a legacy `workspace_id` binding continues to mint tokens.